# Code Review: Credential Snippet for Claude Code on Amazon Bedrock

A developer proposed this Bash snippet for the onboarding guide of a team that builds purpose-built software with Claude Code on Amazon Bedrock. Team members access AWS as IAM users, and the values are meant to be each person's IAM user access key.

```bash
export AWS_ACCESS_KEY_ID=your-access-key-id
export AWS_SECRET_ACCESS_KEY=your-secret-access-key
export AWS_SESSION_TOKEN=your-session-token
```

**Comment 1: The third line does not fit.** `AWS_SESSION_TOKEN` is required only with temporary credentials. For an access key that belongs to an IAM user, leave it out.

**Comment 2: State the scope.** These variables set the key in the current shell only. The alternative for an IAM user's key is `aws configure`, which saves it to a profile in the `~/.aws` directory.

**Comment 3: Reconsider IAM user keys.** AWS warns against using an IAM user's access keys when developing purpose-built software or working with real data. The first condition describes this team, and the warning covers the key whether it is exported or saved with `aws configure`.

**Comment 4: Preferred replacement.** Have developers sign in through the browser with their AWS Management Console credentials, which provides temporary credentials. AWS recommends this method for people who access their account as the root user, as an IAM user, or through federation with IAM. Note in the guide that the `aws login` command requires AWS CLI 2.32.0 or later.

**Comment 5: Another option.** An Amazon Bedrock API key lets Claude Code authenticate with a bearer token in place of AWS credentials. The token works only for Amazon Bedrock, so it will not serve for other AWS services.